**I have to swap out most of a large Claude IP allowlist, far more than 450 entries. What's the procedure?**

Split the work across several writes to the Claude Admin API's IP allowlist endpoints (beta, header `admin-ip-allowlist-2026-10-22`). Each range added or removed is one change, and a request allows 450.

1. Read the list and pick up to 450 changes toward your target, adding ranges before removing the ones they replace.
2. Send the list with those changes.
3. Repeat from the response until the list matches the target.

Every intermediate list takes effect, so your own address must be in each one. If the list is already full at 1,000 ranges, old and new ranges can't sit side by side. Free up room first by removing ranges that nothing uses or combining several into one broader range.